Lena manages software rollouts at an Enterprise-plan hospitality group. She wants Claude silent across Slack by default and active only in two channels where the revenue team is trying it.

Claude Tag, which runs `@Claude` in Slack, handles this with a default and exceptions. **Respond in all channels** is at the top of the **General** tab on the **Slack** page, at **Claude's access > Channels > Slack**, and that page sets the default for every workspace and channel. With the switch off, Claude is off in channels, except where the channel's or its workspace's own enable switch is on. Lena turns it off, then turns on **Enable Claude Tag in this channel** on each trial channel's page. She also checks that no workspace has its own switch on. Direct messages from members who have connected a Claude account are unaffected.